**Q: I want Claude to look up a compound's structure, its targets, any trials, and its reported side effects. Does ToolUniverse have sources for all of that?**

Yes, the ToolUniverse desktop extension in the Claude Desktop App covers each of those needs with its chemical and drug databases. PubChem has chemical structures and biological activities, and ChEMBL has bioactive drug-like small molecules. For targets, DrugBank is a database of drugs and drug targets. ClinicalTrials.gov supplies clinical trial information. The FDA databases cover adverse events, along with drug approval, prescribing information, indications and contraindications, and drug interactions. These are external resources owned by third parties, and ToolUniverse disclaims responsibility for their accuracy, completeness, and continued availability.